**Why you write down the previous Secret name**

Partway through a Helm switch to a new connect token on a Claude Enterprise MCP tunnel, you record the name of the Secret that held the old token, then replace it with the new name. That record tells you what to remove at the end. After the Owner has revoked the old token, go through every cluster where you created a new Secret and delete the one with the recorded name. The name comes from the `tunnel.connectTokenSecret` setting in your Helm values, as it stood before the switch.